**Q: I'm done using Google to sign in to Claude. How do I disconnect it, and can I still get into my account afterwards?**

You can still log in, using only the emailed login link from "Continue with email." To unlink your Google account from Claude:

1. Locate "Claude by Anthropic" in Google's list of connections and click it.
2. Click "See details."
3. Click the "Stop using Sign in with Google" button.

These steps apply if you previously authenticated to Claude with Google. They are also the recommended fix when Google login is giving you trouble. In that case, clear the existing connection the same way, then try logging in to Claude again with "Continue with Google."